**SigV4 clients and `can_retry` in the Anthropic Ruby SDK**

SigV4 clients in the `anthropic` gem sign every attempt over the exact bytes sent. Enumerable and multipart bodies are therefore materialized first, and `encode_content` passes an already-encoded body through. According to the repository's CLAUDE.md, reusing a signature across retries has shipped twice as 403s. Separately, `can_retry` makes a request whose body contains an `IO` non-retryable on purpose, since pipes can't be rewound.